**After my client sends `subscriptions/listen`, how do I know it worked? Could a change event show up before I get confirmation?**

Look for a message with the method `notifications/subscriptions/acknowledged`. That is how a Model Context Protocol (MCP) server, in version 2026-07-28, confirms a `subscriptions/listen` request, the call that opens a notification stream.

As for ordering, a change event for that subscription won't come first. The acknowledgment is the first message to carry the subscription's ID in `_meta`, under the key `io.modelcontextprotocol/subscriptionId`, and the server sends no other notification for that subscription ahead of it. A `notifications/tools/list_changed` message tagged with the same ID comes only afterward. The ordering rule is stated per subscription, so match messages by ID when you apply it.